**Where usage goes when Cowork's features are inside claude.ai chat**

A member who has turned on Cowork's features inside claude.ai chat does not have that chat and Cowork usage counted under the `chat` or `cowork` product values of the Claude API's beta Analytics API. The experience is named Chat and Cowork unified, and its usage has a product value of its own. Filtering on that value works only where the experience is available. In `BetaAnalyticsProductFilter`, the value is `chat_cowork_unified`.